Cox regression is what Anthropic's clinical-trial-protocol skill (anthropics/life-sciences repository) specifies for a time-to-event primary endpoint. The skill gives the model as:

`h(t) = h0(t) × exp(Treatment + [Covariates])`

The analysis reports the hazard ratio (HR) with a 95% confidence interval and a p-value, along with Kaplan-Meier curves, a log-rank test and the median time-to-event. The proportional hazards assumption is checked with Schoenfeld residuals.